**Requirements and design as one session**

In a traditional software life cycle, requirements and design are separate phases run by separate teams. Analysts formalize an idea into requirements, and designers then parse those requirements back into a design. The split exists for accountability, but it is slow and lossy. The requirements and design play in Claude Academy's AI-native SDLC playbook does both jobs in a single prompted Claude session.

The input is intent.md, the file that records what was asked for. After the product owner approves it, Claude produces spec.md, a combined requirements and design spec, guided by the organization's skills for brand, security, compliance and UX. The product owner reviews the result but does not write it. The target is a spec that the engineering team can plan against, with areas of concern flagged.

The play asks for little up front. A team needs an intent.md file and its brand, security, compliance and UX policies written as skills. For infrastructure it needs only a product owner with Claude access, and that person needs no engineering skill.

Front-end work shows the pattern most clearly. With intent.md accepted, the product owner mocks up the design from it in Claude Design (beta), iterates on the mock, and exports it to Claude Code to build.

Governance moves earlier as well. The skills act as constraints while the spec is being written, so live policy is read and applied at that point instead of conflicts turning up in a review weeks later. Version control logs the spec, the prompt that produced it and the skill versions in force. The product owner signs off on the spec and routes each flagged concern to its named policy owner.